**Q: I wrote one helper in Rust that assumes every session-resource call gives back `BetaManagedAgentsSessionResource`. Is that safe?**

No. In the Anthropic Rust SDK, the beta Managed Agents accessor `client.beta().sessions().resources()` gives each single-resource method its own return type. All three use the path `/v1/sessions/{session_id}/resources/{resource_id}`:

- `retrieve(ResourceRetrieveParams)` sends a GET and returns `BetaManagedAgentsGetSessionResource`.
- `update(ResourceUpdateParams)` sends a POST and returns `BetaManagedAgentsUpdateSessionResource`.
- `delete(ResourceDeleteParams)` sends a DELETE and returns `BetaManagedAgentsDeleteSessionResource`.

The type that your helper expects appears only in the listing. `list(ResourceListParams)` calls `GET /v1/sessions/{session_id}/resources` and returns `Page<BetaManagedAgentsSessionResource>` when awaited.